A freelance data engineer is reading through code that runs inside each isolated machine and cannot find an API key anywhere. She wonders how the process authenticates to Anthropic at all.

The file is `sandbox_runner.py` in the Modal self-hosted sandbox demo of Anthropic's claude-quickstarts repository. It decodes the sessions token from the `ANTHROPIC_WORK_SECRET` environment variable, builds the Anthropic client with that token, and then calls `handle_item()`:

```python
client.beta.environments.work.worker(...).handle_item()
```

`handle_item()` is the per-item form of the SDK worker: it services the one work item that something else already claimed.

The design keeps the environment key in the webhook function. The agent runs arbitrary bash, so it can read whatever the Sandbox holds. The sessions token is scoped to one session, so a leaked one cannot claim another session's work. The runner's output starts with `credential=per-session token`.